A designer testing a web whiteboard wants an automated browser session to grab a shape and keep hold of it, rather than click and let go at once.

The browser toolset in the Claude beta Messages API covers this with `left_mouse_down`. The action presses and holds the left mouse button at a viewport coordinate, and it is paired with `left_mouse_up`, which releases the button, to perform a custom drag.

Its input, `BetaBrowserLeftMouseDownInput`, takes a `target` and an optional `tab_id`. The target is a `BetaBrowserCoordinateTarget`, a point given in viewport pixels, with `x` measured from the left edge and `y` from the top edge, each at least 0:

```json
{"target": {"type": "coordinate", "x": 240, "y": 310}}
```

Because the target type is a coordinate, the designer's grab point is expressed as pixels rather than as an element reference.